**Q: If I turn on the sandbox in Claude Code, am I fully protected from anything Claude runs? I was planning to treat it as my security layer.**

Don't plan on that. Bash sandboxing in Claude Code isn't a security boundary. What it does is narrower: it puts limits on the shell commands that Claude runs. It restricts two things, namely where those commands can write and which websites and servers they can connect to. You can also adjust those limits by changing which folders, hosts, and credentials sandboxed commands can reach. Think of Bash sandboxing as a way to limit the file writes and network connections of Claude's shell commands, and don't rely on it as the security boundary you had in mind.